# An image, a web search and a long conversation in one submission

One request has Claude read an image, another uses web search, and a third continues a multi-turn conversation with extended thinking. All three can travel together, since each is processed independently. System messages, the remaining server tools (web fetch, code execution, MCP connectors, advisor, tool search), most beta features and the beta Resumable Messages, which continue a long response in a later request, are accepted too. The Message Batches API takes nearly any Messages API request, apart from a few unsupported parameters.